# `find` and `get_page_text` Compared in the Claude API's Beta Browser Toolset

Both `find` and `get_page_text` return information about a web page, but they answer different questions. The first locates particular elements, and the second returns what the page says.

| | `find` | `get_page_text` |
|---|---|---|
| Input type | `BetaBrowserFindInput` | `BetaBrowserGetPageTextInput` |
| Required field | `query` (string) | None |
| Optional field | `tab_id` | `tab_id` |
| Result | Up to 20 matches with element references | Visible text content as plain text |
| Config override object | `BetaBrowserFindConfig` | `BetaBrowserGetPageTextConfig` |

A call to `find` depends on its `query`, a natural-language description of the element or elements being sought. Phrases like "add to cart button" and "search bar" are typical. An element reference, which the matches come with, is an identifier for an element on the page.

A call to `get_page_text` needs no description of what to look for. It gives priority to article content when it returns the visible text, and it is suited to documentation, articles and other pages heavy with text.

Tab selection works identically in the two actions. The `tab_id` field is an optional string or null that names the tab to act on, and leaving it out directs the action to the active tab. The `form_input` action follows the same rule.

The Claude API's beta Messages reference gives each of these actions its own object for config overrides, as the last row of the table shows. `form_input` has a counterpart named `BetaBrowserFormInputConfig`.